**Q: Merge conflict in `lib/anthropic.rb` after a codegen sync in anthropic-sdk-ruby. How do I resolve it?**

That file is the Anthropic Ruby SDK's explicit list of `require_relative` lines, and it holds both generated and hand-written entries. The repository's CLAUDE.md gives a three-part recipe. Keep every hand-written `require_relative`. Take the generated side exactly as it is, which means accepting the lines it removed as well as the lines it added. Finally, check that the library still loads:

```
bundle exec ruby -e 'require "./lib/anthropic"'
```